Bidders on an antiques auction site tend to send several short messages in a row. The site's chat helper inserts an operator note about the current high bid after the first message and then adds the bidder's next message behind it, producing the order user, system, user.

The Claude API restricts what can come after a mid-conversation system message, which is a `role: "system"` entry inside `messages`. It must either be the final entry or be followed by an `assistant` turn. A user message directly behind it breaks that rule, so the note belongs at the end of the list:

```python
messages = history + [
    {"role": "user", "content": "Is the clock still open? What should I bid?"},
    {"role": "system", "content": "Current high bid on the clock: 240."},
]
```

Once Claude's reply is appended after it, the note is followed by an `assistant` turn. Only supporting models accept these entries; others return a 400.